**Q: Could I add a blank text block purely as a spot to hang my cache marker? And can an individual citation be marked?**

A: Neither works with Claude prompt caching. Empty text blocks can't be cached, so a blank placeholder is no use as a home for `cache_control`; mark a block that has real content. Citations are sub-content blocks, pieces nested inside another block, and sub-content blocks can't be cached directly either. Cache the top-level block instead. With citations on the Claude API, that means the top-level document content blocks that the citations draw on. Caching those referenced documents is how prompt caching and citations are used together.